**Troubleshooting computer use in the Claude Code CLI**

These entries cover `computer-use`, the built-in MCP server that lets Claude control apps on a Mac. It needs macOS 14 or later and an interactive session. Pro, Max, and Ultra plans have it. Team and Enterprise plans have it in public beta, with v2.1.336 or later and an Owner's activation.

**Claude Code no longer asks "Turn on computer use?"** Answering **Turn off** stops the question in every project until you enable computer use in `/mcp`. **Not now** would have let Claude Code ask again later.

**You chose Turn on, but one project still lacks it.** That answer covers all projects except those where computer use was disabled in `/mcp`. Enable it there.

**You are looking for Accessibility on macOS 27.0 to 27.2.** The permission appears in System Settings as **Device Control and Data Access**.

**Clicks and typing are unreliable on macOS 27.3 or later.** Clicking **Choose Apps** causes this. Under **System Settings > Privacy & Security > System & App Protection Override**, remove the terminal app, add it again with **+**, and click **Override System Protections**. That option gives the terminal app control of the whole Mac.

**Claude cannot click the desktop, the Dock, or a Finder window.** All three need Finder approved for the session. The approval prompt warns that Finder can open, change, or delete any file, and run apps and scripts.

**An approved browser can be seen but not operated.** Control depends on app category: browsers and trading platforms are view only, terminals and IDEs are click only, and most other apps get full access.